An insurance quoting agent on `claude-sonnet-5-5` uses strict mode for its tools. The team wants to stop loading eighty definitions up front, but one engineer objects: if tools arrive midway through a conversation, the API might have to rebuild the strict mode grammar each time one appears.

On Claude 5.5 and earlier models, that doesn't happen. The Claude API builds the grammar for strict mode from the full list of tools. With the tool search tool, that full list is in every request anyway, because `defer_loading: true` only keeps a definition out of the context window until Claude discovers it. Combining `defer_loading` with strict mode therefore doesn't make the API recompile the grammar.

The team can add `tool_search_tool_regex_20251119` or `tool_search_tool_bm25_20251119` to `tools` and defer the rarely used quoting tools. This grammar behavior is stated for Claude 5.5 and earlier models only.